The deploy tool at a catering business prints "nothing was saved" whenever an upload gets a server-side error. After one menu-planning plugin upload, that message turned out to be false.

In the Plugins API for Claude Enterprise, a `503` can carry `error.details.error_code` equal to `registration_pending`. This code describes a half-finished outcome: the uploaded files were stored, while the plugin's skills could not yet be made available to members of the organization.

The tool should read the code and report both parts, for example "files stored, skills not available to staff yet." It should also avoid resending automatically. After any `500`, `503` or lost response, an upload might have been stored, unlike reads, validations and served-version changes, which are safe to repeat. Logging the response's `request_id` gives the team the value to quote when contacting support.